Months ago, someone at a publishing house took Anthropic's directory out of the company's Claude organization. Editors now ask Dele, an Owner, why colleagues at other companies can browse plugins that they cannot find.

A removed Anthropic catalog source can be restored from **Marketplaces** in **Organization settings** on Team and Enterprise plans. The first click depends on which layout the organization shows. If Dele sees a **Plugins & skills** page with a **Marketplaces** tab, he selects **Add**, then **Add marketplace**, then **Browse Anthropic sources**, and finally **Add** beside the source he wants. If **Marketplaces** is a page of its own, there is no initial **Add** step: he begins at **Add marketplace**, continues to **Browse Anthropic sources**, and selects **Add** next to the source.